"Acknowledge & continue" is the button that moves a Claude Console organization deletion forward. It appears in a modal titled "Delete [your org name]", where the bracketed part is the name of the organization being deleted. The modal opens after a Console Admin clicks "Delete organization" on the Organization page, and the Admin clicks "Acknowledge & continue" to proceed.